An integrations developer at a travel agency is moving Claude Code sessions to runners in the agency's own network. She goes through the logins saved in Claude Tag to see which will still work once requests pass through the agency's proxy.

That proxy is the self-hosted Agent Proxy (public beta), which adds a saved credential to a session's request after Anthropic allows the request. Two kinds of Claude Tag access don't work with it: Claude can't use federated connections or **Body parameter** credentials through the proxy. She should flag every service that depends on either kind before the move.

The proxy takes credentials from three places: its secrets file (a YAML file on the proxy's machine), its own cloud identity on AWS or Google Cloud, and credentials saved in a bundle in **Organization settings > Claude Tag**.